A Claude Messages API response is a JSON object containing the assistant's message. Its fields are `model`, `id`, `type`, `role`, `content`, `stop_reason`, `stop_sequence`, `stop_details` and `usage`, which reports `input_tokens` and `output_tokens`. In this example from `claude-opus-5-6` (reply text shortened), `stop_reason` is `"end_turn"` and the other two stop fields are `null`.

```json
{
  "model": "claude-opus-5-6",
  "id": "msg_013mHbppMPd2PrVJzGMZPt2D",
  "type": "message",
  "role": "assistant",
  "content": [
    {
      "type": "text",
      "text": "Here are some effective search strategies..."
    }
  ],
  "stop_reason": "end_turn",
  "stop_sequence": null,
  "stop_details": null,
  "usage": {
    "input_tokens": 21,
    "output_tokens": 305
  }
}
```